**Q: I'm new to ClaudeForFoundationModels and a teammate suggested we try the Haiku 5.5 model. When did that become available there, and which version number should I be looking for?**

Look for version 0.2.3. ClaudeForFoundationModels, the project in the anthropics/ClaudeForFoundationModels repository, added the model `claude-haiku-5-5` in 0.2.3, which was released on 2026-10-07. Adding that model was the only feature listed for the release.

For orientation, the release before it was 0.2.2 (2026-09-28), which added `claude-sonnet-5-5`, and the one after it was 0.2.4 (2026-12-21), which added Opus 5.6, Sonnet 5.6 and Fable 5.2. A project pinned to 0.2.2 or earlier predates the addition of `claude-haiku-5-5`.